Ravi took the email-sending ability away from his sales assistant earlier in a run. To bring it back, he plans to overwrite the run's parameters with the original full tool list.

That plan won't work. His assistant uses `BetaToolRunner`, the tool runner in the Anthropic TypeScript SDK, where `setMessagesParams()` updates the conversation parameters. Changing `tools` through that method has three limits:

- It misses the prompt cache.
- It does not undo what `addTools()` and `removeTools()` did.
- It works only on a runner created with `thread: false`, which sends the whole history with every request. By default the runner keeps its conversation in a message thread.

Ravi removed the tool with `removeTools()`, under the `inline-tools-2026-09-15` beta, so the way to restore it is the matching method:

```ts
runner.addTools(sendEmailTool);
```

This sends the change as a message and leaves `tools` as first passed.